**Ten thousand badly named scores**

An orchestra's sheet-music archive is full of files called things like "scan_0042". The librarian's developer wants Claude to work with files and shell commands to tidy them, without writing a read-file function, a rename function and a command runner by hand.

Claude Managed Agents (beta, header `managed-agents-2026-04-01`) offers a built-in toolset whose tools run automatically inside the session sandbox. In Python, defining an agent that has it takes one call with three arguments:

```python
agent = client.beta.agents.create(
    name="Score Organizer",
    model="claude-opus-5-6",
    tools=[{"type": "agent_toolset_20260401"}],
)
```

`name` labels the agent, `model` selects a supported model such as `claude-opus-5-6`, and the single `tools` entry of type `agent_toolset_20260401` supplies the built-in tools. The returned object has an `id` and a `version`, which are passed to `client.beta.sessions.create()` to start a session. Files are uploaded or mounted as session resources.